A 3D print farm holds a printer whenever its agent asks a technician for a go-ahead. Some printers stay held for requests that died long ago.

The farm runs Claude Managed Agents (beta) with async tools, where scripts make the agent's tool calls. Ending a script makes the server close that script's open calls, including calls still waiting on the technician. A script is ended in cases such as these:

* The application interrupts the agent, or the agent ends the script.
* The server can't resume the script.
* The thread's open scripts exceed their memory limit.
* The session is at its budget and a rule at the cap applies.
* An error ends the scripts.
* A stop other than the budget fails a workflow run's thread.

A closed call gets a result with `is_error` set to `true`, which is the farm's cue to release the printer.